**Claude Platform as the scope of the customer bucket procedure**

Claude Platform is the platform that the setup steps for a customer's own bucket and key cover in Enterprise Frontier Safeguards (EFS). Those steps connect an Amazon S3 or Google Cloud Storage bucket that your customer holds and link a workspace to that customer. An organization working on any other platform begins with the EFS availability information rather than with these steps.